SemVer as Cargo defines it (https://doc.rust-lang.org/cargo/reference/semver.html) governs the version numbers of the Anthropic Rust SDK, the `anthropic` crate for the Claude API. SemVer is short for semantic versioning. One caution applies: the SDK is in beta, so a minor release that comes before version 1.0 can include breaking changes.